**Q: Counting tokens with context management on. How do I see the size before it was applied?**

Look at `original_input_tokens`. In the Claude API's beta Messages reference, which includes the token-counting endpoint `POST /v1/messages/count_tokens`, the object `BetaCountTokensContextManagementResponse` has a number field named `original_input_tokens`. Its value is the original token count before context management was applied, which gives you the unmanaged size of the input. The similarly named `BetaContextManagementResponse` and `BetaContextManagementConfig` are separate objects; the field described here belongs to `BetaCountTokensContextManagementResponse`.